# Service account membership in the Anthropic Terraform provider

The Anthropic Terraform provider manages an Anthropic organization and its Claude Managed Agents resources as code. It is in public beta, so breaking changes may require updates to a configuration, and it is installed from the Terraform Registry under the address `anthropics/anthropic`. One of its resources, `anthropic_workspace_service_account`, represents a membership: it adds a service account to a workspace and gives that account a role there.

A membership is described by three arguments. All three are required, and all three are Strings. The first, `service_account_id`, identifies which account to add, using its tagged ID. The second, `workspace_id`, is the ID of the workspace that the account joins. The third, `workspace_role`, is the role that the account is assigned in that particular workspace.

The role is chosen from a list of four values: "workspace_admin", "workspace_developer", "workspace_restricted_developer" and "workspace_user".

The provider's reference example shows the three arguments together:

```terraform
resource "anthropic_workspace_service_account" "example_workspace_service_account" {
  workspace_id       = anthropic_workspace.example_workspace.id
  service_account_id = "svac_01SDCCSbTxrXDpWc1phhtcfK"
  workspace_role     = "workspace_admin"
}
```

Each argument in this block is supplied differently. The workspace ID is not typed out; it comes from a reference to another resource, `anthropic_workspace.example_workspace.id`. The service account is named by a literal sample string that begins with `svac_`. The role is one of the four permitted values, in this case `"workspace_admin"`.